An access token with the `flagged_messages:read` scope is one credential for reading flagged messages through the Safety Cases API, a beta part of Anthropic's Compliance API. On Claude Platform, the token's reach has a firm boundary: a message is readable with it only when one of the organization's Safety Cases lists that message. A Safety Case is a case that Anthropic sends an organization to investigate, and it names its flagged messages in `transcripts`.